**Unlocking and retiring tools as an agent's task advances**

Consider an agent that plans first and edits files afterward, with a tool list fixed in advance. Rewriting `tools` at the switch can invalidate thinking on Claude models with preserved thinking. The alternative is to declare the full set on request one and mark the editing tools with `defer_loading: true`. When the phase changes, the application appends a system message whose blocks refer to tools by name: `tool_addition` for those it offers, `tool_removal` for those it takes away. This beta capability works with the header `mid-conversation-tool-changes-2026-07-01` or with `inline-tools-2026-09-15`.